Players of a text adventure game type an action and then stare at an animated hourglass. Behind it, the server sends the scene to the Claude API, collects the entire narration, and only then passes it to the browser. The developer has even added a fake typewriter effect that replays the finished text letter by letter, which makes the wait longer still.

Streaming is the Claude API feature that fits. With a streamed request, output reaches the application as it is produced, so the player begins reading at the first visible output instead of waiting for the last. It suits user-facing requests like this one. The gain is mostly in how long the wait feels, so the developer should measure the time until the player first sees anything, track time to first text and time to finish beside it, and run the eval before shipping.